A designer is building a tablet app for warehouse staff who wear gloves and rarely type. The app connects to a Model Context Protocol (MCP) server that offers ready-made templates such as "report damaged pallet". She has seen such templates started by typing a slash and a name, and she wonders whether her app has to copy that.

It doesn't. These templates are MCP prompts: structured messages and instructions that a server exposes so that a user can select them. Prompts are typically triggered through user-initiated commands in the user interface, which lets people discover and invoke them naturally, and slash commands are one example. The protocol itself mandates no specific user interaction model, and implementors may expose prompts through any interface pattern that suits their needs. Her app can show each prompt as a large button that a worker taps.